**What does Claude Code actually do to my local copy of a private plugin marketplace during background auto-update? Is it a pull?**

It's a check followed, when needed, by a fresh clone. Background auto-update first checks the remote for new commits. If your checkout is up to date, Claude Code leaves it alone. If the check finds new commits, or fails because it can't reach or authenticate to the remote, Claude Code clones the marketplace again and swaps the new clone in for the existing checkout. Should that clone fail, your existing checkout stays where it is; on large repositories the re-clone can time out. Setting `CLAUDE_CODE_PLUGIN_KEEP_MARKETPLACE_ON_FAILURE=1` skips the re-clone after a check that couldn't reach or authenticate.